**I'm new to protocol writing and the sample size step gave me several numbers. Which one is the number of people I actually enroll, and where does it end up?**

In Anthropic's clinical-trial-protocol skill (anthropics/healthcare repository), the final enrollment target is `adjusted_n_total`, the total after adjusting for expected dropout. Once the calculator runs successfully, the skill tells Claude to report three figures: `n_per_arm`, the sample size per arm; `n_total`, the unadjusted total; and `adjusted_n_total`. The message template reads:

```
Results:
• Sample Size Per Arm: [n_per_arm from calculation]
• Total Sample Size (Unadjusted): [n_total from calculation]
• Adjusted for Dropout ([dropout]%): [adjusted_n_total from calculation]
• Final Enrollment Target: [adjusted_n_total] participants
```

These results are incorporated into Section 9.2 (Sample Size Determination) of the protocol.